`microsoftAuthDefaultAccount` is a configuration key in Claude Desktop on 3P that affects sign-in to the local Microsoft 365 connector on Windows. With the value `enabled`, the sign-in uses the work account that is already signed in to Windows and skips the account picker. The key comes with requirements of its own, and in some cases users still get the picker even when it is enabled.